Code-review comments from a bot at a web agency are accurate, but engineers merge their pull requests before the comments arrive, and the monthly bill keeps climbing. The bot's prompts were tuned for Claude Opus 5.5, and nobody wants to switch models.

Effort fits this case. It is a setting, chosen per request, that trades intelligence for latency and cost within a single model. When costs are too high and quality is fine, Anthropic advises trying lower effort on the current model.

The loss in quality is real. In Anthropic's internal coding benchmark of 134 repository tasks, run October 21 to 23, 2026 on Claude Managed Agents, Claude Opus 5.5 passed 72.1% of attempts at `medium`, its default, for $4.78 USD per attempt. At `low` it passed 63.0% for $1.84 USD. The agency should try the lower level on its own pull requests.